**Q: Our model gateway sits behind self-hosted Claude Managed Agents. I was planning to allow or deny calls based on the session creator headers. Good idea?**

Don't use them that way. The `creator_subject` and `creator_issuer` sources in `inference.headers`, which carry the session creator's single sign-on subject and the identity provider's `issuer_url`, exist for metering at your own gateway. They aren't for granting access.

Two handling details matter too. When a call goes to an inference provider's own hostname, the server leaves these headers out. When a call goes through your gateway, have the gateway remove both headers before it forwards the call, because a subject can be an email address.